**Q: Step 3 of the clinical-trial-protocol skill just appends the intervention sections to the foundation file from Step 2, right?**

No, it creates a separate file. In the clinical-trial-protocol skill from Anthropic's anthropics/healthcare repository, Step 3 writes Sections 6-7 to a new file named `waypoints/03_protocol_intervention.md`. It reads the Step 2 output, `waypoints/02_protocol_foundation.md`, for context.

The step performs five actions in order. It first verifies that Step 2 is complete, then reads the protocol template identified in the metadata along with the shared guidance. Next it synthesizes the intervention-specific content for Sections 6-7, creates the new file containing those sections, and finally updates the protocol metadata tracking file.